# Backing up a Compose stack before switching releases

A university lab runs data-cleaning agents with self-hosted Claude Managed Agents on Docker Compose. Before upgrading, a researcher wants to save the database and starts hunting for the Postgres user and database names to paste into a dump command.

No such lookup is needed. The Docker Compose backup runs `pg_dump` inside the `postgres` service and encrypts the output with the `age` tool. He runs it from the old Compose directory:

```bash
set -o pipefail
docker compose exec -T postgres sh -c 'pg_dump -U "$POSTGRES_USER" -d "$POSTGRES_DB" -Fc' \
 | age -r "$(cat cma-backup.agepub)" -o cma_server-<old-version>.dump.age
```

Only `<old-version>` changes, to the old release's number. The variables `$POSTGRES_USER` and `$POSTGRES_DB` stay exactly as written. The public backup key, `cma-backup.agepub`, must be in the current directory. The sandboxes should already be stopped, while the rest of the old stack stays up because the backup needs its database.